A technical founder who wants to build an internal worker, a customer-facing agent or a piece of their own product on Claude Managed Agents (CMA) can get help from a skill that runs in Claude Code. Those three are examples, since the skill is meant for whatever the founder wants to build on CMA. The skill is called launch-your-agent, and Anthropic keeps it on GitHub at anthropics/launch-your-agent.